**I'm new to OAuth. My customer refresh call gives errors like `invalid_client` and `invalid_scope`. Did I break the customer's tokens?**

No. In Linked billing, a Claude Platform OAuth beta feature, a refresh that gets a `4xx` other than `429` or `invalid_grant` revoked nothing. Correct the cause and send it again:

* `unauthorized_client`: read `error_description`, which usually names the problem, for example a missing default workspace or `offline_access` no longer being on your app.
* `invalid_client`: your client assertion, the JWT that authenticates your app to `auth.claude.com`, failed. Check its claims.
* `invalid_scope`: either the request included a `scope` parameter, or your app no longer has `billing:attribution`.
* Another `4xx`, such as `invalid_request`: fix the request itself.

Resending doesn't help with `unauthorized_client` caused by a changed or archived operator service account.